# Code review: a CreateAgent body for Claude Managed Agents

The pull request adds this request body for the Managed Agents beta (`managed-agents-2026-04-01`):

```json
{
  "name": "",
  "model": { "id": "claude-opus-5-6" },
  "skills": [
    { "type": "anthropic", "skill_id": "skill_abc123", "version": "1" }
  ],
  "multiagent": {
    "type": "multiagent_20261001",
    "workflows": {
      "type": "enabled",
      "predefined_agents": [],
      "inline_agents": { "type": "disabled" }
    }
  }
}
```

**`name` (blocking).** This field is required and must run from 1 to 256 characters, so an empty string falls short. A `description` would also help teammates; it is optional and allows 2048 characters. The optional `system` prompt allows 100,000.

**`model` (suggestion).** The object form is valid, since the required `model` field accepts `{id, speed?, effort?, inference_geo?}`. With none of the optional keys in use, the bare string `"claude-opus-5-6"` is shorter.

**`skills` (blocking).** `skill_abc123` is the team's own skill, so it belongs under the `custom` type: `{"type": "custom", "skill_id": "skill_abc123", "version": "1"}`. The `anthropic` type is for Anthropic skills, written like `{"type": "anthropic", "skill_id": "xlsx"}`.

**`workflows` (blocking).** Setting `inline_agents` to disabled alongside an empty `predefined_agents` list returns a 400. The rule covers `subagents` as well. Drop the setting to get its default of enabled, or list at least one predefined agent.

**Follow-up work (note).** The author plans to generate the arrays and metadata from configuration. The generator should respect the per-agent ceilings: 256 for `tools`, 500 for `skills`, and 20 for `mcp_servers`, each server uniquely named. `metadata` stops at 16 key-value pairs, with a 64-character limit on keys and a 512-character limit on values.